**Our GCS bucket is multi-region. Can I hook that up so Anthropic writes to it?**

Not that bucket. External Storage in the Claude API, the beta feature for registering a bucket in your organization's own cloud account, doesn't support Google Cloud multi-regions, and it doesn't support dual-regions either.

When `provider_config.type` is `"gcp"` in a request to `POST /v1/organizations/external_storage` (sent with `anthropic-beta: efs-2026-10-01`), the `region` value is the bucket's Google Cloud region, and it has to be a single region. Being a single region isn't sufficient on its own: the region must also be one that the setup guide lists, with `us-east5` as one example. Use a bucket located in one of those listed single regions and register that one.